`{"type": "none"}` on `client_tool_results` removes every client-side tool result from the URL sources of the Claude API's web fetch tool. It is broader than an `"except"` filter naming one code-running tool, which leaves your remaining client tools counting as sources. Those tools can also return text Claude wrote, for example in an error message that quotes it.

```json
{
  "type": "web_fetch_20260318",
  "name": "web_fetch",
  "url_sources": {
    "client_tool_results": { "type": "none" }
  }
}
```